**How to start a multiagent session with the Python SDK**

This guide covers Claude Managed Agents, a beta feature (header `managed-agents-2026-04-01`). It assumes a lead agent that uses the `multiagent_20261001` type, which is unavailable on Amazon Bedrock.

1. **Point the session at the lead agent.** The lead is the agent that the session runs, and its ID is what you pass:

```python
session = client.beta.sessions.create(
    agent=lead_agent.id,
    environment_id=environment.id,
)
```

From there the lead delegates when it needs to, choosing among the saved agents in its `subagents.predefined_agents` list. Unless you turned them off, it can also use inline agents, which are unsaved agents defined at the moment work is handed out.

2. **Add vaults if any agent uses an authenticated MCP server.** Pass `vault_ids=[vault.id]` in the same call. Vault credentials belong to the session, so they reach every thread, meaning each agent's separate event stream and history. Cover every MCP server that any agent uses, including servers that only subagents declare.

3. **Check the environment's networking.** In a `limited` environment, the call returns a 400 error if the lead, or an agent in the `predefined_agents` list of `subagents` or `workflows`, declares an MCP server on a host missing from `allowed_hosts`. Add the host, or set `allow_mcp_servers` to `true` in the environment's networking to switch the check off.

4. **Apply overrides with their reach in mind.** Agent configuration overrides supplied at session creation can swap out the MCP servers of the lead agent and of its `self` copies, which are the copies allowed by a `{"type": "self"}` list entry.